**I exported `ANTHROPIC_CONFIG_DIR` on my Mac, and now the Claude SDK ignores `~/.config/anthropic`. Bug?**

No, that is the expected lookup order. The configuration directory is where the Claude SDK finds profiles, the named configuration files used for Workload Identity Federation settings. The SDK locates the directory in this order:

1. `$ANTHROPIC_CONFIG_DIR`
2. `~/.config/anthropic` on Linux and macOS
3. `%APPDATA%\Anthropic` on Windows

Because the environment variable comes first, it wins over the platform location on your Mac. Unset it to go back to `~/.config/anthropic`, or move your profile files into the directory that the variable names. A teammate on Windows who hasn't set the variable gets `%APPDATA%\Anthropic` instead.